**Activity says `completed`, endpoint says `attestation: null`. Problem or not?**

*I'm comparing stored Compliance API activities with Security posture results daily.*

It depends on `status` and timing. Assume the newest activity is `attested`, `changed`, or `renewed` with `completed`.

The urgent case is row 6 of the decision table. The activity's `created_at` is later than your first run for the organization, and the first run comparing it shows a `null` `attestation` and `status` `failed` with a `current_value`. The Security posture page may then be showing a failing check as Passed, so flag it for review without waiting.

Outside that case, a `null` attestation is Expected, since the response never shows it, provided `status` is neither `not_attested` nor `failed` with a `null` `current_value`.